Before a planning offsite, the head of platform engineering at a hedge fund is asked to list, on one slide, where his department could put Claude to work. He has a dozen scattered ideas and needs a short structure. The back-office chapter of Anthropic's guide "The AI investment firm," which covers engineering, data, and security, gives four main use cases. The first is running Claude Code under the firm's controls. The second is building systems for agents as well as people. The third is modernizing legacy systems, and the fourth is working with Claude across the software lifecycle. He can sort each of his ideas under one of these four headings and see which ones his team has not yet considered.